**Two services, one crash, different errors**

Jonah is on call for a newsroom that runs two fact-gathering agents, one in Python and one in TypeScript. His alerting looks for a single error message whenever an agent dies partway through a job, and it misses some of the failures.

Both services use the Claude Agent SDK, which runs each session in a Claude Code process. When that process exits mid-run in a deployed service, the error the application receives depends on two things: the SDK language, and whether the CLI reported an error result first.

A single message match therefore cannot be assumed to cover every case. When diagnosing an exit, Jonah notes which language the service uses and whether an error result arrived before the process ended. The troubleshooting entries on CLI process exit cover each message.